**Q: When I budget context for a long Claude conversation, can I ignore thinking? I'm using prompt caching too, if that matters.**

You can't leave it out. On Claude Platform, thinking counts against the context window, so it belongs in your estimate of how much room a conversation uses. Your caching setup does matter here, since thinking also interacts with the prompt cache, and certain changes can invalidate that cache. For a long conversation on the Claude API, that gives you two things to track: the context that thinking occupies, and the changes that would cost you cached content. Both are detailed on the Thinking context and caching reference page, which explains how the counting works and what causes invalidation.